**Typed by default, open when needed**

A typed client library gives a program named fields for everything the API documents. The Anthropic Go SDK does this for the Claude API, and it also leaves a path for data that its types don't describe, in both directions.

On the way out, typed and untyped values can share one request. In this illustration the `Foo` types are invented:

```go
params := FooNewParams{
	ID: "id_xxxx",
	Data: FooNewParamsData{
		FirstName: anthropic.String("John"),
	},
}
client.Foo.New(context.Background(), params, option.WithJSONSet("data.last_name", "Doe"))
```

The struct supplies the ID and the first name, while the trailing option contributes `data.last_name`, a body field with no typed counterpart.

On the way back, properties unknown to a response struct are collected in `JSON.ExtraFields`, declared as `map[string]respjson.Field`. The key is the property's name, and calling `Raw()` on the entry returns its raw JSON as a string. With `message` holding the result of `client.Messages.New()`, a lookup reads like this:

```go
if field, ok := message.JSON.ExtraFields["my_field"]; ok {
	fmt.Println(field.Raw())
}
```

The library itself changes over time. Its releases mostly observe SemVer (semantic versioning), with two stated exceptions: a minor version may include backward-incompatible changes to internals that are technically public but not intended or documented for external use, and it may include changes that the vast majority of users aren't expected to feel in practice. Full backward compatibility across minor versions is therefore not guaranteed.